**Q: I'm building a Mac app that has to summarize a few thousand notes. Could I hand them all to Claude as one batch job using the Foundation Models Swift package?**

Batch processing isn't available through Claude for Foundation Models, the beta Swift package for iOS 27, macOS 27, visionOS 27 and watchOS 27. You drive Claude through Apple's `LanguageModelSession` API, with calls such as `respond(to:)` and `streamResponse(to:)`, and Apple's Foundation Models provider protocol has no representation for batch jobs. Since the package exposes only Messages API capabilities that this protocol can express, batching is one of the features left out. A workload that requires batch processing has to reach Claude some other way than this package.